**Q: Our account is years old. I heard older accounts get a pass on the preserved-thinking error, so Claude Mythos 5.2 should be lenient with us?**

Account age makes no difference there. The preserved-thinking check, which requires a replayed `thinking` block to match the `system` prompt, `tools` and messages that came before it, is enforced for every account on Claude Fable 5.2, Claude Mythos 5.2 and the 5.6 models. Those models have no record-only mode that notes a mismatch and lets the request through. When the check is enforced and a block no longer matches, the default outcome is a 400 error; dropping the thinking instead is opt-in. Claude Mythos 5.1 is described slightly differently: on that model the check is enforced by default.